# How to publish your first Claude Code artifact

On the Pro, Max, Ultra, Team, and Enterprise plans, and subject to further availability requirements, Claude Code can publish session output as an artifact: an interactive web page at a private claude.ai URL that opens in a browser and refreshes in place as the session continues.

**1. Ask for the page.** Name the feature or describe the visual result in everyday language. Claude may also publish an artifact unprompted when the output suits a page. A direct request looks like this:

```text
Make an artifact that walks through this PR with the diff annotated inline.
```

**2. Look at the result.** Once the first publish completes, Claude prints the URL and your browser opens the new page. If you would rather keep the browser closed, set this variable in your environment:

```text
CLAUDE_CODE_ARTIFACT_AUTO_OPEN=0
```

**3. Check the title and icon.** Claude chooses a title and a browser-tab icon that reflects what the page is, for instance a chart or a calendar. The title is what shows in your gallery of artifacts on claude.ai and in shared links. Tell Claude if you want a particular title or tab icon.

**4. Return to the page later in the session.** Press `Ctrl+]` to reopen the session's most recent artifact. Below the prompt, a `⧉` pill displays the artifact's name, and it switches to a count when the session has several. In fullscreen mode you can click that pill to bring up the `/artifacts` list.